**Q: Is it true that my Claude Code Telegram bot can't scroll back through our chat to see what I said earlier?**

That's true. Telegram's Bot API exposes neither message history nor search, so the bot run by the Telegram plugin for Claude Code sees messages only as they arrive. For that reason the plugin has no `fetch_messages` tool, and no `download_attachment` tool for historical messages. The same limit explains why photos are downloaded eagerly on arrival: there is no way to fetch them later. According to the plugin's README, if the assistant needs earlier context, it will ask you to paste or summarize it.